An agent's model configuration in Claude Managed Agents can pin `inference_geo`, which fixes the geography that serves model requests for sessions running that agent. Pinning it to `"us"` brings the US-only inference multiplier with it: those model requests are priced at 1.1x the standard rate. The pin can be overridden per session at session creation, and an agent with no pin follows the workspace's default inference geo on each request.